**One value per add-value request**

The Admin API request that adds a project tag value, `client.beta.organization.apps.project_tag_keys.values.create` in the Python SDK, puts exactly one value on a tag key's list per call. A tag key is the category that Claude Enterprise usage and cost are reported on, such as `cost_code`. The request is part of a beta for eligible Claude Enterprise organizations. For a bulk load, an organization owner can import a CSV file from the tags page in claude.ai, at `https://claude.ai/admin-settings/tags`.